`installed_at_customer`, `at_customer` and `in_transit` are the three customer-side containment locations in the `ncr-writeup` skill of Anthropic's Claude for Manufacturing plugin, and each usually has immediate urgency. `installed_at_customer` is not visible in the plant's records, so the typical action is to ask the customer whether any parts have been installed or shipped on. `at_customer` comes from delivered shipment records in the ERP, and the typical action is to notify and request quarantine of the receipt. `in_transit` comes from not-yet-delivered shipment records in the ERP, and the typical action is to intercept at the carrier.